**"Stay in the box" (Binder Gauntlet cluster rule 1)**

"Stay in the box" is the first rule in the cluster guide of Binder Gauntlet, the binder design guide in the anthropics/life-sciences repository. It governs the Claude Code session that submits GPU steps as batch jobs. Every `kubectl` command must carry its context and namespace explicitly instead of relying on whichever context happens to be current:

```
--context <ctx> -n <namespace>
```

On Slurm, every `sbatch` names the partition. The rule ends with a flat prohibition: "No cluster-scoped command, ever."